**Q: I remember `claude plugin eval` still grading a run after it hit an API error. Now the same situation gives me a flat 0. Am I misremembering?**

Your memory matches the older behavior. Before Claude Code v2.1.299, a run that ended on an API error was graded on what it had produced up to that point.

From v2.1.299, a run whose last request the API answers with an HTTP error, such as a rate limit or a plan usage limit, scores 0 with no grader results. The command prints the stderr warning "ended on an API error and scored 0 without grading" and exits non-zero regardless of the scores and `--threshold`. To see which behavior applies to you, check your version:

```bash
claude --version
```